**Practice problems: predicting cache reuse with four breakpoints in the Claude Messages API**

*Setup.* A repair assistant sends requests with four prompt cache breakpoints, each written as `"cache_control": {"type": "ephemeral"}`. They close four segments in order: T (tool definitions), I (static instructions in `system`), D (retrieved service documents in a second `system` block) and C (the conversation, marked on the final user message). All follow-up requests arrive within the cache lifetime.

**Problem 1.** What does usage show on the very first request?
*Answer:* `cache_creation_input_tokens` equals T + I + D + C. No hit is possible yet, so `cache_read_input_tokens` is 0. Almost nothing lies beyond the last breakpoint, which puts `input_tokens` near 0.

**Problem 2.** The technician asks a follow-up question. Earlier content is untouched, and the fourth breakpoint moves to the new message. Which segments are reused?
*Answer:* All four. `cache_read_input_tokens` covers the tools, instructions, documents and previous conversation. `cache_creation_input_tokens` covers only the previous assistant turn and the new user message, and `input_tokens` is again near 0.

**Problem 3.** A revised service bulletin replaces the text in D while T and I stay the same. What survives?
*Answer:* The first two segments, T and I.

**Problem 4.** The conversation is changed, but tools, instructions and documents are identical. What survives?
*Answer:* The first three segments, T, I and D.

**Problem 5.** State one rule that explains Problems 3 and 4, and apply it to an edit of I.
*Answer:* A change at a breakpoint invalidates that segment together with everything after it, and earlier segments stay valid. Editing I therefore invalidates I, D and C, leaving T for reuse.